**`mouse_move` and the actions that rely on the cursor**

`mouse_move` takes `coordinate: [x, y]` and moves the pointer without clicking, which also serves for hovering. In `computer_toolset_20260801` on the Claude API it has to come before `left_mouse_down` or `left_mouse_up`, since those two accept no input and always act at the cursor.

```json
{
  "type": "tool_use",
  "id": "toolu_...",
  "name": "mouse_move",
  "toolset_name": "computer",
  "input": { "coordinate": [200, 300] }
}
```

Six other members treat `coordinate` as optional and use the current cursor position when it's missing: `left_click`, `right_click`, `middle_click`, `double_click`, `triple_click` and `scroll`.